Session thread routes live under `/v1/sessions/{id}/threads` for Claude Managed Agents sessions on Claude Platform on AWS. Four of them are reads that the `GetSession` IAM action authorizes: `GET /v1/sessions/{id}/threads`, `/threads/{id}`, `/threads/{id}/events` and `/threads/{id}/stream`. The fifth, `POST /v1/sessions/{id}/threads/{id}/archive`, archives a thread and requires `UpdateSession`. `ArchiveSession` does not apply to it; that action is mapped to `POST /v1/sessions/{id}/archive`.